**Estimating Claude API costs with batching and caching. Where's the complete rate table?**

Use the Claude Platform Pricing page, https://platform.claude.com/docs/en/about-claude/pricing. It carries the full price list, and that list includes batch discounts and prompt caching rates.

Check the caching rates per model, because the price of a cache read differs from one model to another. Claude Opus 5, for example, charges $0.50 per million tokens for a cache read, which is 10% of its $5 base input price. On Claude Opus 5.6 the read rate is 5% of base input, and on Claude Fable 5.2 it is 2.5%. For batching, Claude Opus 5 requests sent through the Batch API get a 50% discount on both input and output.